**Q: Where's the log for Claude Code's background session service? And how does it know which sessions to reconnect to?**

The service is called the supervisor. It runs the background sessions that you see in agent view (`claude agents`, a research preview feature), and it keeps two files under the Claude Code config directory:

| Path | Contents |
| :- | :- |
| `~/.claude/daemon.log` | The supervisor's log |
| `~/.claude/daemon/roster.json` | The list of running background sessions |

The roster answers your second question, because the supervisor uses it to reconnect to sessions after a restart. These paths assume the default config directory. If you set `CLAUDE_CONFIG_DIR`, the supervisor uses that directory instead of `~/.claude`. For a summary that doesn't involve opening files, run `claude daemon status`.